**Do we have to re-upload plugins after the encryption key comes back?**

*Writing a runbook for our Claude Enterprise organization. While the customer-managed encryption key was unavailable, the Plugins API showed empty fields and rejected uploads. I figured we'd need to rebuild that metadata by hand.*

Restoring the key is the fix, and it clears all of these Plugins API effects:

- The `null` values in `display_name`, `description`, `manifest_version`, `release_notes`, and `components`
- The `400` responses with `cmek_key_disabled` or `cmek_key_network_blocked` on archive downloads, plugin creates, version creates, and served-version changes
- The blocked deletes of plugins in the library marketplace

The runbook should restore the key first, then resend the requests that were rejected. A library-marketplace delete that returned `400 cmek_key_disabled` left the plugin in place, so include it in the list to repeat.